Results missing from an agent's web searches could be explained by either of two lists: the `allowed_domains` or `blocked_domains` list on the agent's `web_search` tool, or the organization's own domain restrictions. Both had to allow a result before the agent saw it. Claude Managed Agents sessions started honoring those organization restrictions on October 14, 2026, and the **Allow web search** setting on October 6, 2026. Both are web search settings on the Capabilities page of the Claude Console.